**Q: Our webhook stopped reaching the notification service. I figure the smart first move is to dig into the sender's config, since that's the thing that went quiet. Does the On-Call Kit agree?**

It says the opposite. For any "A stopped talking to B" symptom, such as webhooks, notifications or callbacks, the kit's deploy-rollout triage reference (a fictional worked example in anthropics/oncall-kit) says to read B's access log for A's calls before theorizing about A. Filter the receiver's access log to the sender's path. The result splits the problem, because no entries at all is a different incident than entries with errors. The reference names the single most common finding as a 403 whose identity surprised everyone.